**Q: I added the built-in `websearch` server to Claude Desktop. Should I also put `"WebSearch"` in `disabledBuiltinTools` so the provider's search isn't used?**

No, don't combine them. In Claude Desktop on third-party (3P), configuring the built-in web search is enough: from then on the app no longer offers provider-side search and sends the model's search calls to the built-in server.

Adding `"WebSearch"` to `disabledBuiltinTools` is the setting for deployments that want no web search at all. It blocks the built-in web search tool too, so using both would disable the server you just set up. Configure `websearch` to choose your own backend, or use the `disabledBuiltinTools` entry to remove search.